**Q: When the "Waiting for API response" countdown in Claude Code hits zero and nothing has been written yet, what happens? What if the answer was already complete?**

At zero, Claude Code aborts the stalled connection, and the outcome depends on how far Claude got. If Claude hasn't yet completed a block of text or a tool call, and hasn't started one after finishing its thinking, Claude Code either retries the request or ends the turn with an error. For example, if the response stalls a second time after Claude finished thinking but before any text or tool call, the turn ends with `The response stalled before a response was produced`. If Claude had already finished its response when the abort happened, Claude Code simply ends the turn normally.